A developer building a catalog tool for a furniture marketplace asks an agent to rewrite 500 listings. Watching the job, she sees no more than 64 helpers busy at any moment and suspects a bug in her setup. The job is a workflow run in Claude Managed Agents (beta), where a program written by the agent runs other agents in session threads that the server creates as needed.

What she sees is the concurrency limit. One run can have 64 threads working at once, and at that point the run creates no more threads until one finishes. Reaching the limit holds back new threads and doesn't end the run. The API doesn't guarantee this number, so her progress estimates and client logic shouldn't depend on exactly 64 working threads.